Diode Computers is a company that designs and manufactures custom circuit boards with AI. Its toolchain turns circuit board design into a software problem. Anthropic's article of December 12, 2025 draws a comparison with software: much as software engineers can be more efficient with tools like Claude Code, Diode applies the same techniques to help electrical engineers design boards that are ready to fab in hours.